**Q: IAM grants for the EFS accounts are in place. Can anything else in Google Cloud still shut Anthropic out of the bucket?**

Yes, three kinds of control can. For Enterprise Frontier Safeguards (EFS, in beta) customer-owned storage, review each one on the bucket's project.

A VPC Service Controls perimeter needs an ingress rule that admits Anthropic's accounts to `storage.googleapis.com`. The rule has to accept them from any source, so don't narrow it by origin.

IP filtering must not reach Anthropic's accounts, and the same goes for an IAM deny policy. Anthropic's accounts here are the seven `anthropic-efs-` service accounts whose addresses end in `@anthropic-storage-us.iam.gserviceaccount.com`.